**Support reply: one request template, several Claude models**

Thanks for the logs from your router. It sends the same extended thinking template (`thinking.type` set to `enabled`, plus a fixed `budget_tokens`) to whichever Claude model it picks. You reported two problems and asked whether changing platforms would help.

**The 400 on one of your routes.** The `invalid_request_error` you pasted was:

```text
"thinking.type.enabled" is not supported for this model. Use "thinking.type.adaptive" and "output_config.effort" to control thinking behavior.
```

That route points at a model with no extended thinking. Extended thinking is a deprecated setting, meant for earlier models where adaptive thinking isn't available. The models that support it are `claude-mythos-preview`, `claude-haiku-4-5-20251001`, `claude-opus-4-6`, `claude-sonnet-4-6` and `claude-opus-4-5-20251101`. For the failing route, migrate the request from `budget_tokens` to adaptive thinking and effort.

**Missing thinking on Claude Opus 4.6.** Your template sends the `interleaved-thinking-2025-05-14` beta to get thinking between tool calls. Claude Opus 4.6 supports extended thinking but disregards that beta, so sending it accomplishes nothing on that route. Switch the Claude Opus 4.6 route to adaptive thinking.

**Platforms.** Extended thinking is stable on Microsoft Foundry, Amazon Bedrock, Amazon Bedrock (bedrock-runtime), Claude Platform on AWS, both Google Cloud offerings (Claude Models on Google Cloud in its Anthropic managed and Google managed forms) and the Claude API. Both of your problems trace to the model and not to platform status, so the fix is in the router: choose the thinking settings per model.